Two oddities turn up when a developer audits the database settings of a bakery chain's ordering assistant, built on self-hosted Claude Managed Agents. One connection string names four database hosts but only two ports. Another is a URL whose main part names one database while its query, the part after the `?`, names a different one.

Either would stop the server from starting after an upgrade, no matter which release he upgrades from.

For ports, a string must give either a single port or one port for each host. With four hosts, that means one port or four, never two.

For URLs, the query must not give a different user, password, host, port, or database from the rest of the URL. When the two disagree, keep the query's value and delete the other. Here, the database named after the `?` stays.